A command-line script for a museum's catalogue team freezes on the line that starts listening to its agent. Nothing prints. Creating the session worked a moment earlier, so the developer suspects the agent has stalled.

The cause is the HTTP client. A Claude Managed Agents session's event stream is open-ended, and PHP's default buffered PSR-18 client never returns for it. In the PHP SDK, `$client->beta->sessions->events->streamStream()` therefore needs a streaming Guzzle transporter, meaning a Guzzle HTTP client configured for streaming that carries this request:

```php
$streamingClient = new GuzzleHttp\Client(['stream' => true]);

$stream = $client->beta->sessions->events->streamStream(
    $session->id,
    requestOptions: ['transporter' => $streamingClient],
);
```

Only `streamStream()` calls require the change. Other calls, such as `$client->beta->sessions->events->send()`, keep the default client, which explains why session creation behaved normally while the listening call hung.